**Can a Claude Code cloud session fetch JSON schemas from SchemaStore?**

*Q: My linter downloads schemas from json.schemastore.org. Will that be blocked in a fresh Claude Code cloud environment?*

No, it works with the default setup. A new cloud environment uses **Limited** network access with the **Allow package managers** checkbox checked, and that combination opens an allowlist of domains. The list has a "Schema and configuration" group with four hosts:

* json-schema.org
* www.json-schema.org
* json.schemastore.org
* www.schemastore.org

These hosts are reachable on the condition that the checkbox stays checked under **Limited** access. One exception applies: if your organization has the unified HIPAA configuration applied, the domains its sessions can reach are documented separately, so check that list instead of relying on this one.